**Q: I want a fallback when a request ends in a refusal, but my API provider doesn't do fallbacks on the server. Am I stuck writing it myself in TypeScript?**

No. Version 0.103.0 of the Anthropic TypeScript SDK (2026-06-09) covered both situations. It added support for server-side fallbacks on refusal, and it added a client-side fallbacks middleware meant for API providers that do not support server-side fallbacks. The middleware is the piece that fits your setup, while the server-side route suits providers that offer it.

The feature grew in version 0.115.0 (2026-07-24), which expanded the client-side fallback credit token types and added a default option for server-side fallbacks.